**Decision guide: is the RingCentral Chat plugin for Claude a fit?**

The RingCentral Chat plugin connects Claude to RingCentral Team Chat. Four questions help in deciding whether to add it from the Claude marketplace.

**Do your goals match the intended use?** The listing addresses individuals as well as teams, and it names three aims: using AI to automate administrative chat tasks, catching up on fast-moving discussions, and collaborating efficiently inside RingCentral Team Chat. A person or group with one of those aims is the audience it was designed for.

**Does your team keep shared items in chat?** Beyond messages, the plugin handles what the listing calls shared artifacts, including team tasks, notes, calendar events and code snippets. Claude can create these items, retrieve them and update them through the plugin.

**Which tools will Claude gain?** There are nine: `about_ringcentral_mcp_tools`, `find_person`, `manage_adaptive_card`, `manage_chat_item`, `manage_incoming_webhook`, `manage_post`, `manage_team`, `read_team_chat` and `send_post`.

**Can you accept change?** The integration is currently in Beta, a period in which features are being refined and user feedback collected. Its listing cautions that functionality and server features may evolve in response to community and user feedback, so a team building routines around the plugin should expect that details could shift.